To classify Claude Enterprise usage and cost by project, an administrator can set tags on projects through a beta Admin API. Setting or removing a project's tags, and extending a tag's list of values, needs an Enterprise Admin API key with the `write:project_tags` scope. Checking which tags exist, which values they list, and which projects carry them needs `read:project_tags`. A project being private doesn't exclude it: both scopes work on projects organization-wide.